# Decision guide: filter, group or resize pages in the Messages Usage API

The Messages Usage API (`usage_report/messages` under `https://api.anthropic.com/v1/organizations`) belongs to Anthropic's Admin API and needs an Admin API key. It returns Claude API usage in time buckets, and its query parameters answer different questions.

| Question | Parameter | Example value |
|---|---|---|
| How much did a particular model use? | `models[]` | `["claude-sonnet-5-5"]` |
| How much ran on the standard tier? | `service_tiers[]` | `["standard"]` |
| How does usage divide across dimensions? | `group_by[]` | `["model", "service_tier", "workspace_id"]` |
| How many buckets should a page hold? | `limit` | `24` |

**Filter when the subject is already known.** `models[]` restricts the report to the listed models, and `service_tiers[]` restricts it to the listed tiers. The two work together in a single request alongside `starting_at`, `ending_at` and `bucket_width`, with both timestamps formatted as `%Y-%m-%dT%H:%M:%SZ`. In the Claude Cookbook, a week filtered to `claude-sonnet-5-5` on the standard tier at `bucket_width: "1d"` produces seven entries in `data`, one for each day.

**Group when the goal is comparison.** `group_by[]` accepts several dimensions together. After grouping by model, service tier and workspace, code can read `model`, `service_tier` and `workspace_id` from each result, which helps with allocating usage to teams by workspace.

**Set `limit` to shape the pages.** It counts time buckets per page. Pairing `limit: 24` with `bucket_width: "1h"` makes each page a single day, so three days arrive as 72 buckets spread over 3 pages. The maximum per request depends on the width: 1440 buckets for `1m`, 168 for `1h` and 31 for `1d`.